**Q: I build data integrations for a living, so I'm curious how NBIM got Claude working with its own data. What did they use to connect it?**

They used MCP, the Model Context Protocol. Norwegian Bank Investment Management (NBIM), manager of Norway's sovereign wealth fund, built custom MCP integrations that connected Claude to its internal data sources. Anthropic's financial services guide to building autonomous AI agents names one of those sources specifically: NBIM's Snowflake data warehouse. These integrations were part of a wider implementation in which Claude for Enterprise was deployed to all 700 NBIM employees, under a strategy centered on both technical integration and organizational change management.